Threshold compaction in the Claude Messages API is a beta feature (beta header `compact-2026-01-12`) that summarizes older context once input tokens reach a threshold. It is configured as one entry in `context_management.edits`, and that entry takes four parameters. `type` is a required string that must be `"compact_20260112"`. `trigger` is an object that sets when compaction happens. `pause_after_compaction` is a boolean, `false` by default, that controls whether the API pauses after generating the summary. `instructions` is a string, `null` by default, that holds a custom summarization prompt.